**A batch ended on a click. How does Claude find out what the click did?** *All I returned was "OK".*

A text acknowledgment doesn't show Claude the screen. With the `computer_toolset_20260801` toolset, supported models such as Claude Opus 5.6 typically finish a batch action (several desktop actions returned in one response) with `screenshot`, to observe the outcome before determining what to do next. Some batches end without one.

For those, your application can attach a screenshot as an extra `image` block on the batch's last result, here the `tool_result` for the click. Claude then always receives the current state of the screen, and you save the round trip of waiting for it to request a screenshot.